**What does it cost to write a prompt to the cache versus read it back on Claude Fable 5.2?**

With prompt caching, you pay one rate to store tokens and a much lower rate to reuse them. Claude Fable 5.2 and Claude Mythos 5.2 share these USD rates, where MTok means one million tokens:

- 5-minute cache write: $10/MTok
- 1-hour cache write: $16/MTok
- Cache read, covering both hits and refreshes: $0.20/MTok

The read figure is the $8/MTok base input price times 0.025. Claude Fable 5.1 and Claude Mythos 5.1 apply that same multiplier to their own base input price. Don't reuse $0.20/MTok for other models, because cache read prices differ by model.